Live captions in a cooking-class companion appear piece by piece as Claude writes them. The developer is taking the `anthropic` Python SDK from 0.x to 1.x and wants to know which of that incremental-delivery code to inspect.

Streaming, meaning replies delivered as they are generated, puts two patterns on the upgrade inventory:

- `messages.parse(stream=...)`, found as any `.parse(` call that passes `stream=`.
- `isinstance(` checks against `Stream` or `AsyncStream` that are aimed at message streams.

```bash
rg -n -F ".parse("
rg -n -F "isinstance("
```

Both searches are broad, so the results need filtering. A `.parse(` match counts only if the call passes `stream=`, and lookalike names such as `urllib.parse` or pydantic's `.parse_obj` are unrelated. An `isinstance(` match counts only if it tests against `Stream` or `AsyncStream`. Whatever remains joins the checklist of SDK call sites.